Any id listed under `chat_messages[].generated_files[].id` in a Compliance API chat messages response (`GET /v1/compliance/apps/chats/{claude_chat_id}/messages`) is valid for downloading the matching Claude-generated file. An id may look like `claude_gen_file_abc123`, but client code should handle it as an opaque string, attaching no meaning to its internal format. The value is sent as `claude_gen_file_id`, the path parameter of `GET /v1/compliance/apps/chats/generated-files/{claude_gen_file_id}/content` in the Claude API.